`AnthropicBedrock` is the SDK client for the legacy Amazon Bedrock integration for Claude, the one identified as `bedrock-runtime`. It is a different client from `AnthropicBedrockMantle`, which serves Claude in Amazon Bedrock. The legacy integration offers both global endpoints and regional endpoints, and some features are not supported on it.